A museum audio guide speaks Claude's answers aloud while they stream in. Its old client, written for Claude API version `2023-01-01`, keeps the previous chunk and cuts that many characters off the next one to find the new words. On version `2023-06-01`, the voice starts skipping words.

The subtraction is no longer needed. Version `2023-06-01` introduced a new format for streaming server-sent events (SSE), the messages that deliver a reply piece by piece. Completions became incremental: `" Hello"`, `" my"`, `" name"`. Previously they were cumulative, each repeating everything so far: `" Hello"`, `" Hello my"`, `" Hello my name"`.

Each piece is now entirely new text, so the guide can voice it as received and append it for the transcript. In Python, where `speak` is the guide's own function:

```python
speak(piece)
transcript += piece
```